**Exact model ID strings to grep for after the November 2026 announcements?**

*Searching our repos. Claude API only.*

Search for four strings, in two groups.

Retired on November 30, 2026 (Claude Sonnet 4.5):

```
claude-sonnet-4-5-20250929
claude-sonnet-4-5
```

Deprecated on November 23, 2026 (Claude Opus 4.5):

```
claude-opus-4-5-20251101
claude-opus-4-5
```

The first group is already broken: from the retirement date on, every Claude API request to Claude Sonnet 4.5 returned an error, under the dated ID and the short ID alike. The second group had its Claude API retirement set for January 22, 2027, and that date covers both of its IDs. Anthropic recommended Claude Sonnet 5.5 as the replacement for the first group and Claude Opus 5.5 for the second. Other platforms' dates are listed on the Model deprecations page.